`tokio::spawn` lets a Rust event loop for Claude Managed Agents (beta) go back to `stream.try_next()` while a slow custom tool or approval is still in progress. Without it, work placed inline in the `match` finishes before the next event is read, so the loop answers one call at a time. This arm, where `approve` is your own approval function and `confirm` sends the decision, is an inline example:

```rust
Event::AgentToolUse(call) if call.evaluated_permission == Some(Permission::Ask) => {
    confirm(&call.id, approve(&call.name, &call.input)).await?;
}
```

Blocking code goes into `spawn_blocking` instead.